One customer of an online furniture shop complained that the assistant gave a confusing answer on Tuesday. Mei, a support analyst, has the identifier for that exact conversation and wants to know what happened in it.

The assistant is an Agentforce agent, so the relevant tool is the `agentforce-d360-analyze` skill in the Agentforce ADLC plugin, which is listed in the Claude marketplace. This skill gives a Data Cloud 360° view of a single Agentforce session. It is meant to trigger when a user asks to trace, inspect, summarize or describe a specific Agentforce session by session id. One accepted form of id is the Agent Session UUID, shown in the skill's description as `019d…`.

Mei therefore asks for a summary or a trace of the session and supplies its id, which is the kind of request the skill is meant to respond to.